**Does the webhook payload contain the work to run?**

*I figured the `session.status_run_started` event would carry the job for my Claude Managed Agents self-hosted worker, so no polling is needed. Right? Python SDK.*

Not in Anthropic's sample handler. There, the event serves as a wake-up signal: the handler checks `event.data.type` and then drains the environment's work queue. It loops over the poller with `async for`:

```python
async for work in client.beta.environments.work.poller(
    environment_id=environment_id,
    environment_key=environment_key,
    block_ms=None,
    reclaim_older_than_ms=2000,
    drain=True,
    auto_stop=False,
):
    ...
```

Besides the environment ID and key, four settings appear: `block_ms` is `None`, `reclaim_older_than_ms` is `2000`, `drain` is `True`, and `auto_stop` is `False`. The loop body hands each claimed `work` item to `handle_item()`. Self-hosted workers remain in beta.